Every edit in the pull request looks right, and a zoo's developer is ready to move the animal-feeding assistant's cluster connection to a newer chart. A reviewer asks whether anything outside the repository has to change too.

One thing does. The zoo runs an MCP tunnel on Claude Platform (research preview), installed with a 1.x version of the Anthropic Helm chart using programmatic access. In that mode the chart's setup component authenticates to the Tunnels API through Workload Identity Federation, under a federation rule with a scope. Going from chart 1.x to 2.0.0 means updating that scope in the Claude Console:

- Old scope: `org:manage_tunnels`
- New scope: `workspace:manage_tunnels`

Because this change is made in the Console rather than in `values.yaml`, the developer adds it as a separate upgrade step, next to moving the tunnel ID from `api.wif.tunnelId` to `tunnel.id`.